**What inputs does the issuer archive call take?**

*Writing a small wrapper for archiving federation issuers via the Claude API. Which parameters and headers do I need to expose?*

Very few. The Archive Federation Issuer endpoint has one path parameter, `federation_issuer_id`, a string holding the ID of the federation issuer (the registered external OIDC identity provider) that you want to archive. It goes into the URL:

```
POST /v1/organizations/federation_issuers/{federation_issuer_id}/archive
```

An ID looks like `fdis_01SDCCSbTxrXDpWc1phhtcfK`. The endpoint also accepts an `anthropic-version` header, which is an optional string, for example `anthropic-version: 2026-10-21`. Separately from those inputs, your wrapper has to authenticate with an OAuth access token carrying the `org:admin` scope, as Admin API keys are not accepted here.